# Who is responsible for what when a vendor's customer holds the EFS bucket

In one Enterprise Frontier Safeguards (EFS) arrangement, a company offers Claude to its own customers and one of those customers keeps the Amazon S3 bucket in its own AWS account. The company supplies the `OrganizationId` for the CloudFormation template, and duties divide as follows.

**The company** registers the bucket and presses "Test setup" in the Claude Console.

**The customer's deployer** gives the company the AWS account ID, bucket name and AWS region ahead of the deploy, appends `UserProfileId=<user profile ID>` to the command, and reports back once the stack is deployed.

**The customer's IAM administrator** controls which employees can read transcripts and review files, using those employees' own policies. Reading needs `s3:GetObject` on `transcripts/`, `review-cases/`, `review-responses/`, `review-summaries/` and `review-notices/`, `s3:ListBucket` restricted to those folders through an `s3:prefix` condition, and `kms:Decrypt` on the key. Earlier versions call for `s3:GetObjectVersion` and `s3:ListBucketVersions`, limited the same way. Other folders get no S3 grant, because that key encrypts retained data too. Anyone who writes responses also needs `s3:PutObject` on `review-responses/*`, along with `kms:GenerateDataKey` and `kms:Decrypt` on the key.

**The customer's reviewers** save responses under `review-responses/` using the bucket's default encryption. Anthropic cannot read a response that another KMS key encrypts.

**The customer's account owner** decides who shares the AWS account. Narrow reviewer policies do not constrain someone who can create IAM roles or holds wide S3 and KMS rights. That person can read transcripts, review files and file metadata, delete files, and cut off Anthropic's access. The owner can turn on CloudTrail data events for the bucket to log every delete that a role makes, with the role and its source identity named. Objects removed by lifecycle expiry do not appear in those events.